Three features of a podcast production suite (show notes, chapter titles and guest research) each run on a different Claude model. The developer keeps a calendar of guessed shutdown dates, updated whenever a rumor appears in a chat channel.

Guessing is unnecessary, because Claude Platform has a page called "Model deprecations" at https://platform.claude.com/docs/en/about-claude/model-deprecations. It covers every Claude model and gives two things for each: the lifecycle status and the retirement commitment. The developer can look up all three models there and fill the calendar from that page.

Claude Mythos 5.1 illustrates the two kinds of information. Its status is "Active (verification required)", and its retirement is set for no sooner than September 1, 2027. That date marks the earliest point at which Claude Mythos 5.1 could be retired, so it belongs in a calendar as a lower bound.